**A colleague told me Anthropic's adoption playbook for financial firms goes foundation, then pilot, then scale. Did she remember that correctly?**

She did. The adoption playbook in Anthropic's deployment guide for financial services has three phases, and they are called foundation, pilot, and scale. For each stage, the guide gives the actions and pro-tips that Anthropic says work there. Anthropic introduced the guide in its article "Deploying Claude across financial services" on May 5, 2026, and described the playbook for adopting Claude as one that "firms can run against today."